**Q: I was looking at the Knock plugin in the Claude marketplace and assumed it was only a bundle of skills, with no server connection. Is that right?**

No, it also includes a connection. Alongside its seven skills, the Knock plugin for Claude has an MCP (Model Context Protocol) connection named Knock, and that connection points to mcp.knock.app. The marketplace listing on claude.com shows it first under "What's included," with the note "Connects to mcp.knock.app." The plugin's summary line names both parts: "Skills and MCP tools for building notifications with Knock."